The Makefile of a solar-panel quoting tool on the Claude API has a target that fetches records of Anthropic staff viewing messages. Now the team wants a second target for messages that Anthropic kept past normal retention, and the developer expects to write a new client.

A copy with one changed value is enough. Both records come from Access Transparency on the Compliance API Activity Feed. Human views have the type `anthropic_access` and preservations have the type `cmek_preserve`, so only the filter changes:

```bash
curl --fail-with-body -sS -G \
  "https://api.anthropic.com/v1/compliance/activities" \
  --data-urlencode "activity_types[]=cmek_preserve" \
  --data-urlencode "limit=50" \
  -H "x-api-key: $ANTHROPIC_COMPLIANCE_ACCESS_KEY" \
  -H "anthropic-version: 2026-10-21"
```

The step that parses the output is shared too. Preservation events carry the same fields as access events and differ only in the event type, so a parser that handles one handles both.